In Anthropic's Claude for Financial Advisors plugin, the `/pre-meeting` skill has Claude follow its summary of the prep document with one closing set, with nothing between the parts. First are four further analytics reads: thematic and factor exposure, concentration and flagged issues, a peer or model comparison, and a wealth projection. The advisor can take none, one or several. Next is any topic past the three already researched, offered only when a research platform is connected. Last is the option to convert to .docx or .pdf, or to make the document longer or shorter.